**The life of an enforcement action on a Claude API user profile**

Anthropic can place an enforcement action, either a `restriction` or a `ban`, on a user profile. While the action is open, it sits in the profile's `enforcement_actions` list with its `type`, `id`, `reason`, `opened_at` time, and an `expires_at` time that may be `null`. The `enforcement_status` field condenses that list into one value.

Consider a profile passing through four stages:

| Stage | Open actions | `enforcement_status` |
| --- | --- | --- |
| Nothing open | none | `unrestricted` |
| A restriction opens | restriction | `restricted` |
| A ban also opens | restriction, ban | `banned` |
| The ban ends | restriction | `restricted` |

The last row shows that the end of one action doesn't always clear a profile. Should the status hold a value outside these three, handle it as `restricted`.

Organization webhooks, a Claude API beta, define an event for each end of this life: `user_profile.enforcement_action_opened` and `user_profile.enforcement_action_resolved`. The second covers both a resolution by Anthropic and the passing of `expires_at`, and after it the action is gone from `enforcement_actions`. Delivery of these two events isn't live, so Anthropic doesn't send them, although you can register for them and prepare a handler.

One ending produces no event at all. When a profile is deleted, its open actions end silently, and a later retrieval of the profile returns `404`.

The events are defined to follow the profile, never to lead it: one goes out only once the profile shows the change. They may also be late or out of sequence. A resolved event that lands before its opened event is harmless to a handler that retrieves the profile and acts on what it shows now.